**When exactly does Claude's holiday 2026 double-usage offer start and stop, and is there something I have to switch on?**

There's nothing to switch on. Anthropic's Holiday 2026 usage promotion applies its 2x automatically to eligible accounts on Pro, Max, Ultra, Team and seat-based Enterprise plans. It begins on December 21, 2026 at 11am PT and ends on January 3, 2027 at 4pm PT, and between those times your Claude usage goes twice as far. From 4pm PT on January 3, usage counts at its usual rate again. Anthropic calls it a limited-time thank-you, and it may end or change the offer early.